Amara, a graduate student cleaning survey scripts, works in the Code tab of the Claude desktop app. She wants fewer interruptions during a long task and has heard that a classifier model can review Claude's actions in her place.

That describes Auto, one of Claude Code's permission modes, which set what Claude can do without asking. In the Code tab she switches modes with the mode selector in the row under the prompt box. If the prompt box's **+** menu shows **Permission mode**, she switches there.

When Amara opens the list, Auto is grayed out. If it is grayed out or missing, three things need checking against the auto mode availability requirements: the selected model, her Desktop version, and her organization's settings. These directions cover the Code tab only, because Cowork has permission modes of its own.